Consider three inputs to an application that wants cited answers from the Claude API: an essay, a text-bearing annual report in PDF form, and a podcast transcript. The essay is prose, which points to the plain text document type. The report belongs in the PDF type because it is a PDF file with text content. The transcript calls for custom content, the type that also fits lists, unusual formatting, and any need for finer-grained citations.